# Briefing: moving a Zoom Team Chat integration from local development to production

**Scope.** This briefing summarizes deployment and security guidance from the `build-zoom-team-chat-app` skill, which ships in the partner-built Zoom plugin in Anthropic's knowledge-work-plugins repository on GitHub.

**Development setup.** While a chatbot runs locally, the skill relies on ngrok to expose it. A developer runs `npm install -g ngrok`, then `ngrok http 4000`. The HTTPS address that results, with a path such as `/webhook`, goes into the Zoom Marketplace as the Bot Endpoint URL.

**Production setup.** The skill's Deployment Guide, `concepts/deployment.md`, is the reference for this stage. It treats Nginx reverse proxy setup, base path configuration and OAuth redirect URI setup.

**Security practices.** The skill names five:

1. Always validate webhook signatures using the `x-zm-signature` header.
2. Sanitize messages by holding them to 4096 characters and removing control characters.
3. Confirm that JIDs, the identifiers for users and channels, take the form `user@domain` or `channel@domain`.
4. Store credentials in environment variables and never hardcode them.
5. Use HTTPS, which production webhooks require.

**Limits to design around.** The skill lists these values for Zoom Team Chat:

| Limit | Value |
|---|---|
| Message length | 4,096 characters |
| File size | 512 MB |
| Members per channel | 10,000 |
| Channels per user | 500 |

The 4096-character cap in the second security practice is the same number as the message length limit in the table.